The firewall template at a crane-hire company admits outside traffic only from named addresses. Its dispatch assistant runs on Claude Platform on AWS, and the developer now wants the assistant's traces to reach the company's own collector.

An address list is the wrong control for this traffic. On Claude Platform on AWS, the IP addresses that OpenTelemetry span deliveries come from can change, so an IP allowlist can start blocking real deliveries. Authenticate them with a request header instead.

A destination, the setting that holds the OTLP endpoint URL and how to authenticate with it, accepts request headers. Give it a secret value, for example in the `headers` argument when creating the destination with the Python SDK:

```python
headers={"authorization": "Bearer YOUR_OBSERVABILITY_API_KEY"}
```

Then configure the collector, or the load balancer or reverse proxy in front of it, to check that header on each request.